Testing whether a migrated agent can now start workflow runs needs care in Claude Managed Agents (beta). A session that was opened while the agent still had the `coordinator` type won't show the change, because the update to `multiagent_20261001` (a type that Amazon Bedrock doesn't take) doesn't reach sessions that already exist. To run on the updated `multiagent` block, create a new session once the update is done.